A museum's collections developer halted a cataloging agent midway through renaming scans and updating the loans database. The session history marks both calls as interrupted, and she is about to report that nothing changed.

That label isn't proof on a self-hosted Claude Managed Agents server. While the agent's status is `pausing`, any worker can start a queued command or file write, including one that the history shows as interrupted. MCP and custom tool calls that were already sent can finish under the same label.

The two kinds of call need different checks. For the file renames, which are commands and file writes, she stops the sandbox and checks whether the last tool calls took effect. For the database update, which went through an MCP or custom tool, she stops her application and reads the tool's own records to see what was written.